# Reference: client error statuses in the Plugins API

The Plugins API manages plugins and plugin marketplaces for Claude Enterprise organizations. Its errors use the standard Claude API error shape, and the body includes a `request_id` to quote when you contact support.

**400** covers invalid input, an operation that does not apply to the plugin or marketplace, and a query parameter that the endpoint does not recognize. An organization that is not a Claude Enterprise organization also gets it, with the text `this endpoint is not supported for this organization type`. Requests that do not send the `ce-plugins-2026-09-01` beta have further causes: a missing or invalid `anthropic-version` header, a beta that the API does not recognize, a beta that the organization has no access to, or two betas that conflict.

**401** means that the `x-api-key` header is missing or the key is not recognized.

**403** means that the key lacks the required scope. It is also the answer to a request that uploads to, changes the served version of, or sets the default for a member's plugin or personal marketplace. Deleting a member's plugin is allowed.

**404** means that the resource was not found. When the API is not enabled for the organization, the endpoints also return it and read as nonexistent.

**409** has three causes: a name is taken, a version's `content_scan` reads `processing`, or a conflicting upload is in progress.

**413** means that the request body is over 200 MB for an upload or over 32 MB for marketplace validation.

When one status has several causes that need different handling, the error also carries `error.details.error_code`. One example is `plugin_name_taken` on a `409`. If the cause involves a plugin or a version, `error.details.plugin_id` or `error.details.plugin_version_id` identifies it.